Trying to halt one misbehaving worker inside a dynamic workflow run by interrupting its thread has no effect in Claude Managed Agents (beta): an interrupt that names one of a run's threads stops nothing. What a client can halt is the agent's own turn, by addressing the session's primary thread or by naming no thread at all. Even then, the interrupt ends none of the open runs. The event in question is `user.interrupt`, and the thread it targets is given in `session_thread_id`.